Henrik copied a model ID from a colleague, checked the spelling twice, and still gets a "model not found" 404 error in Claude Code. He had set a specific Google Cloud region close to his office.

With Claude Code on Google Cloud's Agent Platform (formerly Vertex AI), this error calls for two checks. First, he opens Model Garden in the Google Cloud console and confirms that the model shows as Enabled. Second, he verifies that the model is available in the location he specified.

The location check matters because some models are not offered in specific regions at all. They are served only on `global` or on multi-region locations such as `eu` and `us`. If Henrik's model is one of those, he needs to use one of the locations where it is offered.